# Prompt Review: Strengthening a Description Prompt

In Claude Academy's "AI Fluency for K-12 Educators" course, Description means communicating a vision so that an AI model can act on it. The teacher describes what good looks like through clear, specific prompting. This review checks an illustrative prompt against the course's "Differentiated materials challenge" exercise.

**First attempt**

```text
Make a practice set on fractions.
```

The exercise expects a Description prompt to name four elements: the standard or learning target, the range of learners in the room, at least one specific accommodation need, and what students will do with the material. This attempt gives only a topic and a format.

**Revised attempt**

```text
I teach 4th grade math and open lessons with a short worked example.
Create a practice set for this learning target: compare two fractions
with different denominators. My students range from those still using
fraction strips to those ready for word problems. Several read below
grade level and need key vocabulary defined in context. Students will
complete the set in pairs, then explain one answer aloud. I have
uploaded my unit plan, a rubric and a practice set I consider strong.
```

**Review notes**

- All four required elements now appear: the target, the learner range, the vocabulary accommodation and the paired activity.
- The opening sentence covers the teacher and a teaching habit. The course holds that sharing more about yourself, your students' needs and your teaching habits makes Description more effective.
- The closing sentence follows the course's advice to upload past materials. Unit plans, rubrics and strong examples help AI match the voice and rigor of the teacher's own work.